**Can I bump EFS transcript retention in our S3 bucket to 90 days?**

No. In the Terraform setup file for an Enterprise Frontier Safeguards (EFS) bucket on Claude Platform, `transcripts_expiry_days` accepts only whole numbers from 1 to 28, and 28 is the default. Leave it at the default unless Anthropic gives you a different number.

The setting also governs review summaries. A summary expires after the same number of days as a transcript, or after `review_expiry_days` (the expiry for review files) when that value is shorter.

Expiry does not erase the object immediately. An expired transcript first turns into a noncurrent S3 version, which expires 3 days later. An expired summary stays as a noncurrent version for at most 3 days.